# Self-test: the Agent Sandbox API change on GKE

These questions concern self-hosted Claude Managed Agents on Google Kubernetes Engine (GKE), where sandbox pods depend on the Agent Sandbox add-on.

**1. What forces a migration at all?**
Automatic GKE upgrades swap the add-on's `v1alpha1` API for `v1beta1`, and the sandboxes have to follow.

**2. The cluster check shows only `v1beta1`. Can you conclude that no migration is needed?**
Not yet. Each environment's install is checked as well: run `helm get manifest cma --namespace cma` with that environment's Helm release and namespace, and read the API version of the `SandboxTemplate` object. `v1alpha1` in either check means you migrate.

**3. Which command reads the cluster's stored versions, and for how many CRDs?**

```bash
kubectl get crd sandboxes.agents.x-k8s.io -o jsonpath='{.status.storedVersions}'
```

Four CRDs are checked. The other three are `sandboxclaims`, `sandboxtemplates` and `sandboxwarmpools`, each with the suffix `.extensions.agents.x-k8s.io`.

**4. A check shows `v1alpha1` on a 1.36 patch older than 1.36.3-gke.1767000. What next?**
Hold upgrades, then move to `v1beta1`. The maintenance exclusion is `no_upgrades`, which GKE limits in length and which 1.37 needs too. Finish the move before the exclusion ends.

**5. How does the answer change at exactly 1.36.3-gke.1767000?**
GKE serves both APIs from there until 1.37.2-gke.1325000, and unmoved sandboxes can break, so hold upgrades and move immediately. This patch, later 1.36 patches and 1.35 use `no_minor_upgrades`.

**6. Why is starting the move wrong at 1.37.2-gke.1325000 or later?**
GKE has removed `v1alpha1`, and no sandbox starts without the move. The path there is to recover the cluster, not to begin with the move.